Only one Azure Function, the one that drafts repair estimates for a bicycle workshop chain, should be able to reach Claude. After clicking through **Connect workload** in the Claude Console, its developer finds the same long identifier saved in two fields and wonders whether one is a mistake.

Both are intentional. In Workload Identity Federation, a federation rule's `match` block states which Microsoft Entra tokens may be exchanged for an Anthropic access token. The narrow form sets `claims.oid` to the managed identity's full object ID as an exact value. A `subject_prefix` holding that same full object ID is equivalent, and the Console wizard sets both:

```json
"match": {
  "subject_prefix": "<FULL_OBJECT_ID>",
  "audience": "<APP_ID>",
  "claims": { "oid": "<FULL_OBJECT_ID>", "tid": "<TENANT_ID>" }
}
```

A wildcard or a partial GUID never belongs in `subject_prefix`, because it matches more identities than intended.